During a quarterly audit, Priyanka notices that two internal add-ons for claude.ai with identical files carry different ratings. The one uploaded long ago is `contained`, and its fresh copy is `privileged`. She suspects a bug.

This is expected behavior in the Plugins API for Claude Enterprise organizations. The `reach` field of a Plugin describes how far its served version reaches, and the value is normally worked out when a version is stored, under the rules of that time. It may therefore not match how the same files would be classified today. An older version can be `null`. It can be `contained` where the same files stored today would be `privileged`, `remote` or `null`. It can also be `privileged` where they would now be `contained` or `remote`. Priyanka notes each version's age in her audit and does not treat an old `contained` as a verdict under current rules.